Qualified legal professionals should review any NDA analysis Claude produces with this skill before anyone relies on it, because Claude's role here is to assist with a legal workflow and not to give legal advice. That condition is marked **Important** in the instructions Anthropic wrote for triage-nda, the NDA pre-screening skill in the Legal plugin of the anthropics/knowledge-work-plugins repository on GitHub, and it covers all of the skill's analysis.